Sofia maintains a customer support assistant for an online retailer. A newer model has just been released, and she plans to swap it in while leaving every other configuration value as it was.

Anthropic's article "How to evaluate new models" advises re-testing every effort level when a new model lands. Effort settings determine how much a model reasons, checks, and explores before it answers. More effort often equals more tokens, so finding the right default setting for one's own work is how a team balances quality and cost. The article notes that Optiver, Deloitte, and Factory each found a new model at lower effort matched or beat an earlier model at higher effort. Before keeping her old setting, Sofia can run her test tasks on the new model at each effort level and choose the default from those results.